**Session UUID variables in self-hosted runner hooks**

A `checkout`, `post-session` or `spawn-runner` hook on a Claude Code self-hosted runner has two session UUID variables set for it, and so does the session. Having the pair present in all of those places came with release 2.1.328 (November 19, 2026). Their names are `CLAUDE_RUNNER_SESSION_UUID` and `CLAUDE_CODE_REMOTE_SESSION_UUID`.